Recruiters using a hiring tool on Claude Sonnet 5.5 ask it to summarize résumés uploaded by strangers through a public form. To save a step, the developer pastes each file's text directly into the recruiter's message before calling the Claude API.

The recruiter doesn't expect Claude to trust what an unknown applicant wrote, and that decides where the file goes. A file the user wouldn't expect Claude to trust is sent only in a `tool_result` block, the content block that carries a tool's result. It doesn't belong in the user's own text or in the system prompt. The developer can give the assistant a tool that fetches a résumé and return the file as that tool's result.

If injected text is later found and removed from the history, remove every thinking block (Claude's earlier reasoning) after its first appearance too.